A support team lead keeps losing a thread somewhere in the company chat where a refund policy was discussed, and he wishes his AI assistant could look it up instead of him scrolling. Zapier employees solve this by using the Zapier MCP in Claude to search Slack by keyword. MCP is the Model Context Protocol, and Claude's integration with it was one of the important reasons Zapier chose Claude, according to Anthropic's Claude Enterprise case study. Reid Robinson, Zapier's Lead Product Manager of AI, said "Claude's ability to work with MCP servers is incredibly powerful," because it connects Zapier's internal tools and data sources, which mattered in the company's complex technical environment.